**I'm building the firewall allowlist. Which Microsoft host does the Claude pane pull `office.js` from?**

That depends on the `?officecdn=` parameter you add to the address when downloading the add-in's manifest, the XML file that tells Office where to load it from. At startup, the Claude for Microsoft 365 pane in Claude for Government (early access) loads Microsoft's `office.js` library from the matching host, and devices must be able to reach it:

- no `?officecdn=` parameter: `appsforoffice.microsoft.com`
- `?officecdn=gcc`: `appsforoffice.gcc.cdn.office.net`
- `?officecdn=gcch`: `appsforoffice.gcch.cdn.office.net`
- `?officecdn=dod`: `appsforoffice.dod.cdn.office.net`

A manifest downloaded with `?officecdn=dod`, for example, needs devices to reach `appsforoffice.dod.cdn.office.net`.